A client service associate, Imani, reads a meeting brief and sees that a household needs cash for a fund that is calling part of its committed money. She handles the paperwork for such payments and asks whether Claude can just send it through.

The brief was built with the alts-brief skill in Claude for Financial Advisors, Anthropic's plugin for Claude Cowork, and that skill never initiates a transaction. It does not start a subscription into a fund, fund a capital call, or place a redemption. Those three actions go through the advisor's normal workflow on their alts platform, for example CAIS or iCapital. The skill's part is to pull positions and activity from the platforms and flag the cash needed for capital calls. Imani therefore uses the flag as information and arranges the funding the way her advisor's team ordinarily does on the platform.